**A large output limit without streaming in Python**

A developer who wants a long Claude response from a non-streaming call in the Anthropic Python SDK has a ceiling of about 21k tokens to consider. Above that approximate figure, the SDK requires the request to be streamed. A limit of 20,000 tokens is high while staying under the cutoff. The Messages API parameter that this rule concerns is `max_tokens`, written in the call like this:

```python
max_tokens=20000,  # Python SDK requires streaming for max_tokens above ~21k
```